Individual Claude accounts are not required in every Excel rollout. The condition is that the organization sends its AI traffic through one of four routes: Amazon Bedrock, Google Cloud Vertex AI, Microsoft Foundry, or an LLM gateway. Where that holds, an admin handles the deployment, and this third-party platform option lets the organization put Claude for Excel, Anthropic's Excel add-in, in place without those accounts.